An e-book publisher's assistant converts manuscripts in a slow job. Whenever Claude pauses for the conversion, the code runs a fixed five-minute sleep, even if the file is ready after twenty seconds, the author types a question, or no conversion was ever started.

Async tools on the Claude API call for something more precise. On a model that supports async tools, Claude pauses by calling the wait tool, and the application can hold that call, which means leaving it unanswered for a while. When `wait` is the response's only call and a call is running, the hold ends at the earliest of three events: a running call has a result to send, the user sends a message, or the time limit passes. The limit is the smaller of `timeout_seconds` and `max_wait_seconds`.

With no call running, the application answers immediately, since no result can arrive. It also skips the hold when the response calls another tool.